**Append-only integration, defined**

"Append-only" describes a Claude Platform integration that never alters what it has already sent, so thinking blocks keep passing the prefix check on models with preserved thinking, such as Claude Haiku 5.5. It rests on three habits:

1. Return every assistant turn exactly as the API delivered it. Thinking blocks with empty text go back too.
2. Construct `system` and `tools` a single time per conversation and reuse that copy on each request.
3. Place each update in a new message at the end of the conversation, and don't move or remove it later.